**What `/commercial-legal:review` outputs**

`/commercial-legal:review` is the contract review command of the Commercial Counsel plugin in Anthropic's claude-for-legal repository. It is run on a contract file, as in the README's example:

```
/commercial-legal:review vendor-msa.pdf
```

The output is a deviation-by-deviation memo measured against the team's playbook, meaning the team's own contract positions. The memo includes specific redline language and a named approver. Like every output of the plugin, it is a draft for attorney review.